**Line-by-line reading of a short Python web search stream**

This is a complete streaming request to the Claude Messages API with the Python SDK.

```python
import anthropic

client = anthropic.Anthropic()                                    # A

with client.messages.stream(                                      # B
    model="claude-opus-5-6",
    max_tokens=1024,
    tools=[{"type": "web_search_20250305",                        # C
            "name": "web_search",
            "max_uses": 5}],
    messages=[{"role": "user",
               "content": "What is the weather like in New York City today?"}],
) as stream:
    for text in stream.text_stream:                               # D
        print(text, end="", flush=True)
```

**A** creates the client. **B** opens the stream in a `with` block and names the model, the token limit, the tools and the messages.

**C** is the entire tool definition. The `type` is `web_search_20250305`, the `name` is `web_search`, and `max_uses` is 5.

**D** prints text as it arrives. That text comes from more than one content block, meaning one indexed piece of the message. In Anthropic's sample response, `claude-opus-5-6` first writes "I'll check the current weather in New York City for you." at index 0. The search call occupies index 1 and the results index 2. The answer starts at index 3, and indexes run up to 17. The opening sentence is therefore a preamble written before any search, not part of the findings.

The loop prints no token counts. Those appear in the `usage` object of two underlying events. At the start, `message_start` lists 2679 for `input_tokens` and 3 for `output_tokens`. Near the end, `message_delta` lists 10682 and 510. Each event also includes `cache_creation_input_tokens` and `cache_read_input_tokens`, which are 0 throughout this sample.